**Fixed images and minimal privileges for tunnel containers**

To keep each image at an exact build, the reference compose file for Claude Platform MCP tunnels (research preview) names it by SHA-256 digest:

```yaml
image: cloudflare/cloudflared@sha256:0e56c13c7058fcef9c4f0e7d83372f82330548dbf8f8b366f3d8b506526d93b2
```

Privilege escalation is switched off with `no-new-privileges:true` under `security_opt`, every Linux capability is removed by listing `ALL` under `cap_drop`, the filesystem is locked by `read_only: true`, and root is avoided through `user: "65532:65532"`. In the programmatic-access file, the services carrying this hardening are `setup`, `cloudflared` and `mcp-proxy`.